The trivago MCP server, which handles hotel and accommodation searches and is offered through the Trivago listing in the Claude marketplace, provides three tools. Their names are:

- `trivago-accommodation-radius-search`
- `trivago-accommodation-search`
- `trivago-destination-price-trends`

All three begin with the prefix `trivago-`, and two of them include the word `accommodation`.